To learn what a Claude Managed Agents session cost when it stopped at its budget, look one event back in the session's stream. Hitting the spend cap produces a `session.status_idle` event with the stop reason `budget_reached`, and the event directly ahead of it holds the final cost. That preceding event has the type `session.usage`, so a handler that wants to record the amount should capture events of this type as they arrive.